**Q: What does the regulatory-legal plugin actually keep track of for me once it's set up?**

The regulatory-legal plugin, part of Anthropic's claude-for-legal GitHub repository, maintains four things. The first is your practice profile, which holds your watchlist of regulators, your materiality thresholds (what counts as important enough to surface) and your feed cadence. The other three are a gap tracker, a policy diff archive and a comment-period calendar.

The profile comes from the setup command, `/regulatory-legal:cold-start-interview`. That skill tells Claude to describe these four items, in its own voice, as part of the orientation it gives once you have chosen between the quick setup and the full setup.